# Decision Guide: How Much to Hand to Claude Duet

Claude Duet (research preview) is a proactive agent that you message in one ongoing thread. Requests of every size start with a message, so the choice is how much to hand over.

| Your situation | What to send |
|---|---|
| You want to see how it works in your apps first | One small task already on today's list, such as "Clear out anything in my inbox that I don't need to read." |
| You have many loose items | Your whole to-do list, typed or spoken, in any order, in one message. Claude Duet can answer the quick questions right away and turn the rest into tasks. |
| You don't know what to delegate | "What could you take on for me this week?" It suggests tasks from your email and calendar, and you choose which to keep. |
| You would otherwise open several apps and assemble the answer yourself | A description of what you need. Claude Duet works out which apps to use and how much effort the job takes. |
| The same chore keeps returning | The whole responsibility, such as "Keep my invoices paid on time. Chase down anything overdue, and bring me the reminders to approve." |

Bigger results come back as files you can review and edit, such as a research brief, a financial model, a slide deck or a dashboard. These larger tasks require more model turns and background work, so they use more of your plan's limits than a quick request does.

A standing responsibility is possible because Claude Duet can keep an eye on your work while you are away. It can also save notes about your preferences and become more tuned to you over time. When you give feedback, include your context or rationale so that it can judge future cases.